What disqualifies an organization from Enterprise Frontier Safeguards (EFS, in beta) on Claude Platform on AWS is having HIPAA readiness switched on. Merely holding a signed agreement with Anthropic is a different situation: a company can have a Business Associate Agreement, known as a BAA, and still use EFS on this platform. Of the two, HIPAA readiness rules EFS out for the organization, while the BAA by itself does not.